**One config, three platforms, and a model that isn't everywhere**

A board-game publisher's rules assistant needs to keep answering while slow simulations run. The team uses Claude Mythos 5.2 on the Claude API and wants to reuse that config on Claude Platform on AWS.

Async tools in Claude Managed Agents provide the behavior. They're in beta on the Claude API, Claude Platform on AWS, and Claude Models on Google Cloud (Anthropic managed), with the header `managed-agents-2026-04-01`. The supported models are:

- Claude Fable 5.2, 5.1 and 5
- Claude Mythos 5.2, 5.1 and 5
- Claude Opus 5.6, 5.5, 5 and 4.8
- Claude Sonnet 5.6, 5.5 and 5
- Claude Haiku 5.5

Claude Platform on AWS doesn't list the three Claude Mythos models. The AWS config needs another model, such as Claude Opus 5.6 or Claude Fable 5.2.